Yusuf's alert rule reads the detailed error code only when the status is 400, so billing and permission failures reach the finance channel as bare numbers.

The beta Claude Messages API also fills `error.details.error_code` for other statuses. These codes include:

- 402: `linked_organization_billing_unavailable`, `linked_organization_spend_limit_reached`
- 403: `linked_billing_required`, `organization_media_urls_disabled`, `permission_not_held`, `user_profile_billing_not_authorized`, `user_profile_not_billable`
- 404: `thread_not_found`
- 409: `skill_read_blocked_undecryptable`
- 413: `request_body_too_large_after_decoding`
- 429: `contract_spend_limit_reached`

Yusuf changes the rule to read the code on every failed response. He matches on the code rather than the status, since the two spend-limit codes in this list arrive under different statuses, 402 and 429. For streaming calls, a status accompanies the code only when the API rejects the request before the stream starts.